Will grouping an agent's tool calls make its answers more accurate? On Claude Fable 5.1 that is the wrong thing to expect, because making one call per turn does not affect the quality of the answer. The real loss from spreading independent calls over separate turns is threefold: more tokens spent, another round trip for each turn, and more wall-clock time. Reducing those costs in a coding or computer-use loop is the purpose of batching independent tool calls.